`ListComplianceActivities` is the IAM action that authorizes `GET /v1/compliance/activities` on Claude Platform on AWS. Another compliance action, `RespondToAccountComplianceReviewCase`, authorizes `POST /v1/compliance/review/cases/{id}/respond`. Both use the `aws-external-anthropic` service prefix. CloudTrail classifies every compliance action as a Management event, the type it assigns to control-plane operations, as opposed to a Data event.